`archive` and `delete` are the two Python SDK methods that end the active life of a Claude Managed Agents (beta) environment, the sandbox configuration that sessions reference by ID. After `archive`, the environment is read-only and no new sessions can be started on it. With `delete`, the environment is deleted. Both methods take the environment's ID.

```python
# Archive an environment (read-only, no new sessions)
client.beta.environments.archive(environment.id)

# Delete an environment
client.beta.environments.delete(environment.id)
```